**Glossary: tool and stop vocabulary in Claude Messages API responses**

**Client tool.** A tool that your own code runs. You declare it in the request's `tools` array with a `name`, a `description` and an `input_schema`, for example `{"type": "object", "properties": {"location": {"type": "string", "description": "City and state"}}, "required": ["location"]}`.

**Server tool.** A tool that the API runs, such as `web_search`.

**Mixed response.** The result when Claude calls a client tool and a server tool in one group of parallel tool calls. The API holds the server tool back so that you can run the client tools first, and it returns `stop_reason: "tool_use"`.

**Waiting call.** The `server_tool_use` or `mcp_tool_use` block in a mixed response that has not run yet. It has no flag or status. The absence of a result block is the only evidence.

**Result block.** The output of a server tool, such as `web_search_tool_result`. Its `tool_use_id` field carries the `id` of the call it answers. If Claude called the waiting tool directly, this block opens the `content` of the response that comes after your `tool_result` message.

**`caller`.** A field on a client `tool_use` block under programmatic tool calling, where code running in the `code_execution` tool issues the call. It names the `code_execution` block responsible. The response looks mixed, but nothing is deferred: the code has started and is paused, and your `tool_result` blocks resume it.

**Stop sequence.** A custom string that ends generation, passed in `stop_sequences`, as in `["END", "STOP"]`. Two similarly named things appear in the response: `stop_reason` takes the value `"stop_sequence"`, and the `stop_sequence` field holds the string that fired.

Requests that enable Resumable Messages (beta) follow that feature's own steps for `tool_use` responses.